REVIEW.md in anthropics/terraform-provider-anthropic says that neither of its two allowed cases needs a new `tools/tfcompat` row. The cases are an error moved from apply to plan and a break that comes with a state migration. The row in question belongs to the mutation table in `tfcompattest/toy_test.go`, which reviewers otherwise request when CI's `breaking-changes` job missed a break, to show that the class is now caught.